The Juno case study, a Claude customer story about an AI health assistant for chronic illness, lays out the problem the product addresses. Finding what drives a flare-up means tracking everything, yet most people won't keep a manual log. Patients also tend to be less than fully candid with the professionals meant to help them, omitting what feels embarrassing or beside the point. As a result, those with the most to gain from pattern detection are often the least likely to produce the data it requires.